**Q: MCP task IDs in Claude Code max out at 128 characters, right? I've been hashing mine down to fit.**

That was the limit before Claude Code v2.1.332. From that version on, the required `taskId` in your MCP server's task answer to `tools/call` can be up to 1,024 characters. Those characters must be printable ASCII with no spaces. An ID that breaks these rules makes the call fail with a tool error beginning `MCP server "<name>" returned a malformed task handle for tool "<tool>"`.

Your shortening still has a use, though. If your server also has to work for people running Claude Code versions earlier than v2.1.332, keep IDs within 128 characters. Something like `build-7f3a9c2e` satisfies both limits.